A pharmacy-software support team tuned Claude's instructions in their escalation Slack channel last month. A new developer, testing a Python onboarding script, is about to run it against that very channel with placeholder text.

The script uses the Claude Tag API (beta, Claude Enterprise only), which configures Claude as a teammate in Slack:

```python
client = anthropic.Anthropic()

channel = client.beta.organization.claude_tag.slack_channels.create(
    slack={"workspace_id": "T01ABCD2EFG", "channel_id": "C05HJKL6MNP"},
    settings={"instructions": "Placeholder text."},
)

print(channel.id)
```

This call sets up the channel and returns the channel object, with its API ID in `channel.id`. On a channel that is already set up, the request replaces whichever settings it sends and keeps the others. Here the tuned instructions would be overwritten by the placeholder, while settings such as `model` would stay as stored. A spare channel is the better test target.